**Review Notes on a Pull Request to an MCP Repository**

A Core Maintainer of the Model Context Protocol (MCP) project opened a pull request that adds a code file, edits specification text and adds a documentation page. Core Maintainers steer the MCP specification and the overall project direction.

**Comment 1, on process.** Opening a pull request was correct. Core Maintainers have admin access to every MCP repository, yet they go through the same pull-request workflow as outside contributors. Their other powers are separate from how they submit changes: vetoing Maintainer decisions by majority vote, resolving disputes, and appointing or removing Maintainers.

**Comment 2, on the code file.** Its header names an open license other than Apache. MCP code contributions must use the Apache License, Version 2.0, known in the project as the "Project License". Either submit the file under that license or ask the Core Maintainers for approval. They may allow an alternative open license or licenses, for inbound or outbound contributions, on an exception basis.

**Comment 3, on the specification edit.** The description labels this text as Creative Commons because it is prose. Specifications follow the same rule as code: they come in under Apache 2.0, and the project releases them under Apache 2.0.

**Comment 4, on the documentation page.** This page is not a specification, so it will be made available under the Creative Commons Attribution 4.0 International license. That license covers MCP documentation with specifications excluded.